**Claude Code in the terminal and object entries**

Claude Code in the terminal, where it follows your Enterprise Admin Console settings for Claude Desktop on third-party (3P), doesn't receive the object entries of the egress allowlist `allowedEgressHosts`. Object entries combine `host` with `tools` or `surfaces`, as in `{ "host": "*", "tools": ["WebFetch"] }`. If the list contains only objects, it doesn't turn on the sandbox in the terminal, and shell commands there can reach every host. To limit those commands, list hosts by name:

```json
["docs.example.com", "*.example.corp"]
```